An orchard-management company ran its harvest-planning agent on Amazon Bedrock without ever naming a Region. Now it is moving model calls to Google Cloud, and the developer plans to change only the provider name.

That one edit isn't enough for a self-hosted Claude Managed Agents server. With `inference.provider` set to `vertex`, the setting `inference.region` (`CMA_INFERENCE__REGION`) is required. It names a location in Google Cloud's Agent Platform and has no default. The `bedrock` provider could fall back on the Region that the AWS SDK's default chain finds, which is why the gap never mattered before.

The second thing to check is the project. `inference.project_id` (`CMA_INFERENCE__PROJECT_ID`) is the Google Cloud project that the calls are made in. It applies only to `vertex`, and it can be left out only when the Google credential itself names a project. Otherwise it is required too.